**Choosing a vault credential type in the Claude API (beta)**

How the secret will be used determines which kind of vault credential you create. An MCP (Model Context Protocol) server that authenticates with OAuth calls for `"mcp_oauth"`. One that takes a fixed bearer token calls for `"static_bearer"`. A secret that should be substituted into the agent's outbound requests calls for `"environment_variable"`. These are the only three choices, and the one you pick goes in `auth.type`. The `auth` object itself must be present in every request to the beta endpoint `POST /v1/vaults/{vault_id}/credentials`.